Sparse instructions and overstuffed instructions are different failures, and each is checked on a different model during Agent Skill testing. Whether there is enough guidance is the question for the fast, economical option, Claude Haiku, because a Skill that performs perfectly on a stronger reasoner might need extra detail there. That stronger reasoner is Claude Opus, noted for powerful reasoning, and its test question runs the other way: does the Skill manage to avoid over-explaining?